A drone-mapping company has hand-written code that walks a folder of survey-report instructions, opens every file and attaches it to an upload for Claude. One copy lives in a Rust service, another in a Python notebook, and both need upkeep.

Claude Platform ships helpers that upload a whole custom Agent Skill directory, meaning a folder with `SKILL.md` and its supporting scripts or resources. The Rust SDK has `Upload::from_dir()`, the Python SDK has `files_from_dir()`, and the CLI has `ant apply` for use in a terminal. In Python, publishing the folder as a new version of an existing Skill looks like this:

```python
from anthropic.lib import files_from_dir

client = anthropic.Anthropic()

new_version = client.skills.versions.create(
    skill_id="skill_01AbCdEfGhIjKlMnOpQrStUv",
    files=files_from_dir("survey_skill"),
)
```

A new version is a complete snapshot, so the folder must hold the full file set.